**Format of the precondition object for memory updates?**

On the Claude API's beta Update a Memory endpoint, `precondition` has a `type` of `"content_sha256"` and a `content_sha256` field with the expected hash of the stored memory:

```json
{
  "content": "Revised notes.",
  "precondition": {
    "type": "content_sha256",
    "content_sha256": "<hash from a prior read or list call>"
  }
}
```

Replace the placeholder with 64 lowercase hexadecimal characters that match `^[a-f0-9]{64}$`; uppercase hex doesn't fit the pattern. Typically you copy the `content_sha256` that an earlier read or list call returned for that memory. If the condition fails, the request fails with HTTP 409.